Ninety days, or 7,776,000 seconds, is the longest expiry that a Claude Files API upload can be given, and one hour, or 3,600 seconds, is the shortest. The clock starts at upload, only whole seconds are accepted, and the choice is final, with no later extension or shortening. An expiry does not amount to guaranteed deletion, so any data-handling plan built on it should first be checked against "File expiration" in the Files documentation. The Python SDK (0.124.0 or later) sets it with `expires_in_seconds`.

```python
client.files.upload(file=Path("catalog.pdf"), expires_in_seconds=7776000)
```